Diego was about to write his own retry loop: catch each blocked answer from Claude Fable 5, then resend the conversation to a second model. The Messages API can do that for him through server-side fallback, a beta feature that was supported on the Claude API and Claude Platform on AWS as of June 9, 2026.

He adds a `fallbacks` list and the beta header to his request:

```bash
curl https://api.anthropic.com/v1/messages \
  -H "x-api-key: $ANTHROPIC_API_KEY" \
  -H "anthropic-version: 2023-06-01" \
  -H "anthropic-beta: server-side-fallback-2026-06-01" \
  -H "content-type: application/json" \
  -d '{
    "model": "claude-fable-5",
    "max_tokens": 1024,
    "fallbacks": [
      { "model": "claude-opus-4-8" }
    ],
    "messages": [
      { "role": "user", "content": "Hello, world" }
    ]
  }'
```

If Fable 5's safety classifiers block the turn, the API automatically retries it with Opus 4.8. The response is annotated, so Diego's code can tell what happened. A refusal can still come back if Opus 4.8 is overloaded or its rate limit is exhausted.